A new hire sees his own camera in a Linux video app but not the other participant, and he needs a map of the code before he starts debugging. The app grew out of videosdk-linux-gtk-quickstart, the GTK template for the Zoom Video SDK.

The Zoom plugin's video-sdk/linux skill describes three layers. The GTK user interface is on top, with self video in the left panel and remote video in the right. A video processing layer is beneath it, and the Zoom Video SDK is at the bottom.

Four key components divide the work. `VideoRenderer` is the SDL2-based rendering engine. `VideoDisplayBridge` connects the SDK to the renderer. `PreviewVideoHandler` manages the camera preview, and `RemoteVideoRawDataHandler` manages remote participant video. Since his missing picture is the other person's, `RemoteVideoRawDataHandler` is the component that matches his symptom.